**Q: I keep hearing that trademark conflicts turn on whether buyers would mix up two brands. How does the ip-legal plugin's clearance memo lay that analysis out?**

It uses a table of likelihood-of-confusion factors. In the memo from `/ip-legal:clearance`, a skill in Anthropic's claude-for-legal repository, each factor gets a one-line flag noting what cuts each way, plus a direction: weighs toward conflict, weighs against conflict, or mixed. The template lists eight factors: similarity of marks (sight, sound, meaning, commercial impression), similarity of goods or services, channels of trade, consumer sophistication, strength of the prior mark, intent, actual confusion, and likelihood of expansion, also called bridge-the-gap. The actual confusion row can read "no evidence surfaced". These entries are flags for attorney review and not verdicts.